The growth-pulse skill in Anthropic's Small Business plugin honors four output preferences besides its default HTML page: docx, md, notion and canva. The content stays the same. Claude is told to produce a DOCX or markdown file, a Notion page created through the connector at a named destination without overwriting anything, or a Canva Doc created through the Canva connector. Each Canva run makes a new design named with the date, and tables become lists. If Notion or Canva is not connected, the skill falls back to the visual artifact and has Claude say why.